**Python example: counting a Claude conversation that has thinking?**

*Need the request shape.*

In Anthropic's Python SDK, call `client.messages.count_tokens` and pass `thinking={"type": "adaptive"}` along with the model and messages. The assistant turn's content is a list: a `thinking` block, holding the thinking text and its `signature`, comes first, and a `text` block follows. The signature below is truncated.

```python
client = anthropic.Anthropic()

response = client.messages.count_tokens(
    model="claude-opus-5-6",
    thinking={"type": "adaptive"},
    messages=[
        {
            "role": "user",
            "content": "Are there an infinite number of prime numbers such that n mod 4 == 3?",
        },
        {
            "role": "assistant",
            "content": [
                {
                    "type": "thinking",
                    "thinking": "This is a nice number theory question. Let's think about it step by step...",
                    "signature": "EuYBCkQYAiJAgCs1le6/Pol5Z4/JMomVOouGrWdhYNsH3ukzUECbB6iWrSQtsQuRHJID6lWV...",
                },
                {
                    "type": "text",
                    "text": "Yes, there are infinitely many prime numbers p such that p mod 4 = 3...",
                },
            ],
        },
        {"role": "user", "content": "Can you write a formal proof?"},
    ],
)

print(response.json())
```

What comes back is an estimated total for the whole request, in the form `{ "input_tokens": 88 }`.